A customer of the voice agent platform Vapi once pointed to a configuration option that existed in the API but had no UI surface yet. Nobody had to wait for a UI to ship, because a team member asked the company's Claude-powered assistant to change it, and the update went through the underlying API. According to the Vapi case study, that assistant, Composer, also cuts debugging from hours to minutes by reading transcripts, diagnosing failed calls and suggesting or applying fixes, while solutions engineers built customer-specific demo agents live during prospect calls.